The output template of the `capacity-plan` skill in Anthropic's Operations plugin frames its Recommendations as hire, contract, reprioritize or delay, followed by a specific action. It closes with a Scenarios table that compares three outcomes:

```markdown
| Scenario | Outcome |
|---|---|
| Do nothing | [What happens] |
| Hire [X] | [What changes] |
| Deprioritize [Y] | [What frees up] |
```